# On-call handover note: Kubernetes rollback, open items

This sample note shows what one shift passes to the next after rolling back self-hosted Claude Managed Agents on Kubernetes.

**Done today**

We redeployed the old release, a 0.17.x version, and restarted the port-forward and the workers that we had stopped. We then started a session and asked the agent to run a command. It ran, so we started the clients again. Had that check or an earlier step failed, the next move was to troubleshoot the deployment with clients still stopped.

**Current state**

Idle cleanup, which deletes `/workspace` files of sessions idle for a set time, is off: `dispatcher.retentionDays` is `0` in the values files that set it. The previous values are written down.

**Watch**

Disk space. Idle sessions keep their files while cleanup is off.

**Do not do yet**

Leave the limit off. Because we run 0.17.x, it waits until we upgrade again. A recent backup restore would add a second wait, for our usual idle limit to pass since the restore, but we did not restore.

**After the next upgrade, in this order**

1. Confirm that neither waiting condition applies.
2. Copy the session files that we want to keep. Sessions past the limit can lose them within minutes of step 4.
3. Set `dispatcher.retentionDays` to the recorded values in the running release's sandbox values files.
4. From that release's archive, upgrade the sandbox chart once per environment, each with its own Helm release name, namespace, and values file:

```bash
helm upgrade cma kubernetes/chart --namespace cma -f cma-values.yaml --wait
```